A data analyst at a smart thermostat maker has built a ticket classifier on the Claude API as a standalone script on his laptop. The engineering team is still debating whether the help desk should notify their code about tickets or their code should check for tickets on a timer. He assumes that nothing can move until they decide.

One task is common to both designs: the routing script needs to be wrapped in a service. In a push-based integration, the support ticket system sends a webhook event to that service, which classifies the intent and routes the ticket. In a pull-based integration, the code fetches the latest tickets on a schedule and routes them at pull time. Neither approach skips the wrapping step, so he can begin turning his script into a service while the push-or-pull question stays open.